**Which Kubernetes Secrets go and which stay once a Claude Enterprise MCP tunnel on Helm has its domain or ID corrected? We never had to store a new connect token.**

In your case, delete only `tunnel-setup`, if that Secret exists. The rules for the three Secrets are:

- `tunnel-setup`: delete any that is there.
- The old connect token Secret: delete it only if you stored a new connect token during the repair. Its name is the one recorded from `tunnel.connectTokenSecret` before switching. You stored no new token, so your current Secret stays.
- `mcp-tunnel`: always keep it.

If the install uses another install name, read that name wherever `mcp-tunnel` appears.